Before committing to an integration project, systems administrator Noor wants to see real member data for her organization from a terminal, without writing a program first.

A single curl command against the Claude API's List Users endpoint, `GET /v1/organizations/users`, does it:

```bash
curl https://api.anthropic.com/v1/organizations/users \
    -H 'anthropic-version: 2026-10-21' \
    -H "Authorization: Bearer $ANTHROPIC_API_KEY"
```

The API key, read here from the `ANTHROPIC_API_KEY` environment variable, travels as a Bearer token in the `Authorization` header. The `anthropic-version` header is optional for this endpoint, and the command sets it to `2026-10-21`. No query parameters are required.

A successful call returns status 200 with JSON containing `data`, the array of members, along with `first_id`, `last_id` and `has_more` for paging. Noor sees at most 20 members, the default page size, until she adds `limit`.